On an online programming course, Claude gives feedback on student homework over several rounds. After round one, the instructor decides that suggested code should carry type annotations. The C# backend currently rewrites its opening prompt to add that rule.

A mid-conversation system message, a `SystemMessageParam` inside `Messages`, carries the rule without that rewrite. With the Anthropic C# SDK, the backend keeps one `List<MessageParam>`, appends the assistant turn and the next user message, adds the instruction directly after that user message, and resends the same `System` value. Here `first` is the round-one response and `messages` is the list it was created from.

```csharp
messages.Add(new AssistantMessageParam { Content = first.Content.Select(b => new ContentBlockParam(b.Json)).ToList() });
messages.Add(new UserMessageParam { Content = "Here is my second attempt." });
messages.Add(new SystemMessageParam { Content = "From now on, include type annotations." });

var second = await client.Messages.Create(new MessageCreateParams
{
    Model = "claude-opus-5-6", MaxTokens = 1024, System = "You are a code reviewer.", Messages = messages,
});
```